To connect Jira or Confluence to Claude, the name to look up in Anthropic's connectors directory is neither "Jira" nor "Confluence". Entries in the directory stand for connectors, not for separate applications, and one connector may serve a group of related tools. Both of these apps are reached through the same entry, the Atlassian connector, so Atlassian is the name to search for.